Months ago, Owen switched off several options in his Claude Pro account. Now he wants a downloadable slide deck for his cycling club, and he'd like Claude to draw on outside data while building it.

The setting he needs is code execution and file creation, which lets Claude run code to generate files. On the Free, Pro, Max and Ultra plans, using Claude on the web or Claude Desktop, he does the following:

1. Open **Settings > Capabilities**.
2. Toggle on **Code execution and file creation**. In the updated Settings layout, this toggle is called **Create and edit files**.
3. Toggle on **Allow network egress** to give Claude access to external data sources.

On Team and Enterprise plans, organization owners manage the feature in Organization settings instead.